**A fixed opponent for every round**

Win rates from different improvement rounds can be compared only if each variant faced the same opponent. For a Claude app evaluated pairwise, that means storing the baseline's outputs a single time and judging each variant's fresh output against those files, with no regeneration. Eventually a variant may beat them almost 100% of the time, leaving the metric unable to separate further changes. The remedy is to add that variant's outputs as another fixed opponent without replacing the old one, and to report two win-rate columns. Such stored artifacts, like `baseline/ref/<id>.html`, are called frozen references.